Holding all MCP servers in Claude Code on the earlier handshake, known as compatibility mode, is possible if you accept losing MCP tasks and running with weaker checks during MCP OAuth sign-in. The switch is read a single time per process, so a change takes hold only in a newly started `claude` process. To opt in, give the environment variable `MCP_SDK_GENERATION` the value `v1`.

```json
{
  "env": {
    "MCP_SDK_GENERATION": "v1"
  }
}
```